# Worked example: interpreting an `anthropic_workspace` result

Suppose an engineer looks up a Workspace with the `anthropic_workspace` data source in the Anthropic Terraform provider. The engineer supplies `workspace_id`, the Workspace's ID as a String, which is the only required argument. All other attributes come back read-only, and in this example four of them have these values:

| Attribute | Value |
|---|---|
| `archived_at` | `null` |
| `data_residency.allowed_inference_geos` | `["unrestricted"]` |
| `data_residency.default_inference_geo` | `"global"` |
| `data_residency.workspace_geo` | `"us"` |

A `null` in `archived_at` means that the Workspace is not archived. An archived Workspace would show an RFC 3339 datetime string there, the same format `created_at` uses for the creation time.

The list in `allowed_inference_geos` holds the permitted inference geo values. The API's value "unrestricted", which means that all geos are allowed, appears in Terraform as the one-element list `["unrestricted"]`.

With `default_inference_geo` at "global", a request that omits the inference geo parameter gets "global". The other available value for this attribute is "us". The `workspace_geo` attribute concerns storage: it is the geographic region for workspace data, its one available value is "us", and it is immutable after creation.

Next the engineer reads `user_profile_id`. A null value would mean that no user profile is attached. If it holds an ID, every inference request through the Workspace must name that profile. Finally, `display_color` gives the hex color code that represents the Workspace in the Anthropic Console.